**Decision guide: the Drift check in the On-Call Kit handoff**

The `handoff` skill in Anthropic's On-Call Kit makes a Drift check a required section of each weekly handoff. It is where the kit notices that the ground has moved between incidents. The skill gives Claude these cases.

**A `STACK.md` binding failed or returned a 403 during the week's work.** (`STACK.md` maps each capability to a connected tool.) Flag it.

**A reference file's first-checks cite a tool or query that no longer responds.** Flag the file.

**The `deploys` feed or announcement channels suggest the infrastructure changed under the playbooks.** A completed migration, a replaced tool or a renamed service all count. Flag it.

**The "Standing work" canvas, which is the routine registry, does not match the channel's actual routines.** Fix the registry, and flag any routine that exists but was never registered.

**An open incident has had no update for longer than the templated threshold, written `{{72h}}` in the skill.** Put it on the zombie list with its three-leg staleness evidence, following the lifecycle section of `ONCALL.md`. Frame it as "close it or update it". Rule 2 of the kit means Claude never closes it.

**Deciding what form a flag takes.** Under rule 9, each flag is a proposal and never an edit. The skill names three kinds: "re-run Discover for this binding," a reference-file amendment PR, or "re-run the replay against post-change incidents", the last tied to the re-validation triggers in `eval/replay.md`.

**Nothing drifted in a quiet week.** The section shrinks to one line: "no drift detected."

The handoff as a whole is held to similar discipline. A quiet week is reported in two lines and no more, because padding it erodes trust in the loud weeks, and a preventable repeat is stated without softening, as in "2 auto-reverts, both preventable."